**Q: I called `CancelStatement` on the Amazon Redshift Data API and got `{"Status": true}` back. That means my query has stopped, right?**

Not necessarily. The `redshift-api` skill reference in Anthropic's claude-tag-plugins repository describes `CancelStatement` as best-effort: the call does not guarantee that the query stopped. The request carries only the statement's ID, and the response is a single flag:

```
Request:  {"Id": "..."}
Response: {"Status": true}
```

To find out what actually happened, verify with `DescribeStatement`, which takes the same `{"Id": "..."}` request and reports the statement's `Status`. A statement moves from `SUBMITTED` to `PICKED` to `STARTED` and then ends as `FINISHED`, `FAILED` or `ABORTED`.